**Q: Going through the oldest Claude Code releases, it looks to me as if fuzzy matching for slash commands was announced twice. Is that so, and what else came with the second mention?**

You read it correctly. Claude Code 0.2.21 listed "Fuzzy matching for /commands", and Claude Code 0.2.26 listed "Fuzzy matching for slash commands".

Version 0.2.26 carried two other additions. One was the new /approved-tools command for managing tool permissions. The other was a word-level diff display for improved code readability. For 0.2.21, fuzzy matching for /commands was the single item in the changelog.